`reference/capture.md` is a reference file in the `build-agent` skill of Anthropic's Small Business plugin, which lives in the GitHub repository anthropics/knowledge-work-plugins. Titled "Capturing the Task", it guides Claude through gathering the details of a business owner's task so that the task can be built into a skill. The file states its goal as "a complete picture without an interrogation" and gives a reason: owners abandon the process halfway through if it feels like filling in a form.